**Closing gaps in test coverage**

When part of a project has no tests, the first job is finding the gap. A prompt to Claude Code such as "find functions in NotificationsService.swift that are not covered by tests" does that. Scaffolding comes from "add tests for the notification service", and more meaningful cases from "add test cases for edge conditions in the notification service". To confirm the results, finish with "run the new tests and fix any failures". This sequence of identifying, scaffolding, adding cases and verifying is the Claude Code recipe for working with tests.